After typing her company's collector address into a form in the Claude admin console, an observability engineer sees usage data arrive from colleagues doing long tasks in Cowork. Nothing shows up from developers working in the Code tab of Claude Desktop, and she suspects a firewall.

The form is behaving as designed. The OpenTelemetry form for Cowork, under **Monitoring** in the admin console's Data and privacy settings (https://claude.ai/admin-settings/data-privacy-controls), applies to Cowork sessions only. In a Cowork session on the local machine, Claude Code never fetches admin-console settings, but the form still takes effect, because the desktop app passes that collector to Claude Code as `OTEL_*` environment variables.

Code tab sessions need their own setup: `CLAUDE_CODE_ENABLE_TELEMETRY` and the `OTEL_*` variables go in the `env` block of the organization's Claude Code managed settings.